A launch coordinator points out that her project doesn't meet any of the company's internal criteria for a privacy review. She is surprised when the triage result still calls for a legally required assessment.

That outcome follows a rule in the use-case-triage skill, part of the privacy-legal plugin in Anthropic's claude-for-legal repository. The skill researches the mandatory assessment triggers for each regime in the practice's configured regulatory footprint. If any applicable regime's mandatory trigger is met, the classification is DPIA MANDATORY, or the equivalent regime-specific mandate. A DPIA is a data protection impact assessment.

The rule applies regardless of the house trigger, meaning the company's own criteria for when an assessment is needed. One regime is enough. The skill describes DPIA MANDATORY as a harder bar than PIA REQUIRED, the ordinary privacy impact assessment result, with DPO/GC involvement likely.